**Adding guidance on top of an MCP server's tools**

"Automatically analyzes and fixes detected bugs in GitHub Pull Requests using Sentry's error monitoring data via their MCP server" is how the sentry-code-review skill, from Sentry, is described. An MCP server supplies tool access, and a skill of this sort layers a workflow over it: ordering several MCP calls, carrying domain expertise, supplying context the user would otherwise have to state, and handling common MCP errors. In Anthropic's guide to building skills for Claude, this category is named MCP enhancement.